Status codes 400, 403, and 404 on a Claude API request from a cloud sandbox with `limited` networking can all point to the same cause. One case is a Messages API request that carries another Claude organization's key, which the API accepts before December 14, 2026; when rejected, it gets a 403 with the text `Access restricted by network policy. Contact IT Administrator.` Errors like these come from the Claude API restrictions on limited sandboxes in Claude Managed Agents (beta).